**Tools called from code that Claude writes can't be strict**

A developer might want Claude to write code that calls a tool and also want that tool's input enforced against its schema with `strict: true`. That pairing was unavailable in the Messages API as of October 2026. Schema enforcement through the flag is strict tool use, and having Claude call tools from code it writes is programmatic tool calling, which doesn't work with strict tools.